**The other participants in my Windows Zoom Video SDK session never get my custom commands. My guess is that I'm sending before the channel is up. Does that sound plausible?**

It matches the documented cause. The command channel example for Windows in the Zoom plugin from Anthropic's knowledge-work-plugins repository attributes commands that are not received to the channel not being connected. Its fix is to hold off sending until the callback `onCommandChannelConnectResult(bool isSuccess)` fires with `true`. You override that callback in your delegate, the class derived from `IZoomVideoSDKDelegate` that receives SDK callbacks:

```cpp
void onCommandChannelConnectResult(bool isSuccess) override {
    if (isSuccess) {
        // Now safe to send commands
    }
}
```